**README for a local `captures/` directory**

This folder holds Claude API request recordings used to diagnose preserved thinking on Claude Haiku 5.5. Under preserved thinking, the API checks each replayed `thinking` block's `signature` against the system prompt, tools and messages that came before it.

**Layout**

- One file equals one conversation, for example `conversation-0001.jsonl`.
- One line equals one request body.
- Every request of the conversation is present, ordered as sent.
- `thinking` blocks and `signature` values in assistant turns are exactly what the API returned.

To compare consecutive requests in a file:

```text
python3 shared/preserved-thinking-migration/prefix_diff.py captures/conversation-0001.jsonl
```

**What is recorded**

The body and the `anthropic-beta` header, and nothing more. The replay script `drop_block_probe.py` (Python, first-party API only) reads just those two things, so storing other headers gains nothing. `x-api-key` and `Authorization` are never written here. If the probe finds a credential in a capture, it prints a warning.

One credential can legitimately appear. An MCP server's `authorization_token` lives in the request body and is sent as our harness sent it, because the connector's tools count toward what the check compares. Record such conversations with a test-scoped token, then rotate that token.

**Rules for the files**

- Do not edit, mask or scrub them. The check works on bytes, and redaction breaks the measurement.
- Remember what follows from that: these are end users' conversations in their original form.
- Never commit them. This folder must be outside the repository or ignored by version control.
- Delete them when the work is finished.